A warehouse agent on Claude Sonnet 4.6 reorders stock by calling a function with validated arguments. After one reorder went out with incomplete details, the developer looked for troubleshooting help.

The agent uses strict tool use, where a tool marked `strict: true` goes through the same grammar pipeline as structured outputs. Troubleshooting structured outputs has an entry titled "A strict tool call is missing or cut off", but it describes only models later than Claude 5.5. Claude Sonnet 4.6 is in the earlier group, which includes Claude Mythos Preview and every model numbered 5.5 or lower.

One piece of advice in that entry does carry over: run tools only at `tool_use`. The agent should read the response's `stop_reason`, place the order when the value is `tool_use`, and hold off for any other value. The entry's remaining explanations shouldn't guide the diagnosis on this model.